The `/pre-meeting` skill in Anthropic's Claude for Financial Advisors plugin has Claude match saved portfolios on the analytics platform to a household the way an advisor would, rather than by exact string, because advisors name them themselves. Its example treats "Henderson Family", "Hendersons Q2 60/40" and "Henderson Family — Pre-Meeting 2026-06-24" as candidates for the Hendersons. A saved portfolio whose name isn't the household's is never used without asking, whatever it holds, since another client on the same model can hold the same funds.